# How to type a geometry estimate by hand

The geometry estimate contract in the claude-for-manufacturing plugin lets an estimator work without Fusion, the plugin's CAD backend. A feature list typed from the drawing goes into the same shape as a generated estimate, and the hours step in `quote-build` runs on it exactly the same way. Model-only fields may be null for this reason: the required core is what someone reading a print can supply.

**1. Fill in the header.** Write one estimate per intake form line. These fields are required:

- `contract_version` and `site`
- `inquiry_ref`, which is the intake form's `rfq_reference`, or the inquiry's own reference where the customer gave none
- `line_no`, the intake form line being estimated
- `geometry_path`
- `drawing_revision_priced_to`

`part_number` / `part_number_verbatim` may stay null for a new part that has no number yet.

**2. Record the path.** Path `C2` covers a drawing supplied as a PDF, an image or a text extract. When Fusion builds it, the model is generated from the drawing's dimensions, tolerances and notes and the origin is `built_from_drawing`. C2 also accepts the origin `hand_entered`, which is the one that applies here.

**3. Complete the model section.** Three fields are required: `origin`, `cad_backend` and `document_integrity`. Set `origin` to `hand_entered`. Set `cad_backend`, whose values are `fusion` or `none`, to `none`; that value also applies to `customer_step` when a STEP file was read as text without CAD.

**4. Leave the model-only fields null.** `document_ref` names the new Fusion document and `generated_at` holds a timestamp, and both are null on a hand-entered estimate. `model_checks` may be null as well. When present, it holds the bounding box and volume read back from the model and the hand calculation they were checked against, each with its unit.